A data scientist at a university research center sent his first Claude Code message in June 2026 and received a block of free usage. His big project was not starting until late in the year, so he asked whether he could save the balance, and what would happen if he spent it all sooner.

Saving it that long was not possible. The $1,000 Claude Enterprise per-seat activation credits, announced on June 2, 2026 for eligible new Claude Code and Claude Cowork users on usage-based Claude Enterprise plans, were set to expire 90 days after they were issued. The clock ran from the issue date, and issuance happened with the user's first message in either product. If he used up the full amount before then, his further usage would be billed as normal under the plan's metered billing.